**Claude Code only answers questions, right?**

*A coworker told me Claude Code is basically a Q&A bot in the terminal, and that I'd still have to make every change myself. Is that accurate?*

That description leaves out most of it. Answering coding questions is one of the things Claude Code does, but Anthropic's terminal-based coding assistant can also edit files and fix bugs, and it helps with development workflows. So you can ask it to explain what a function does, and you can also ask it to repair a bug in that function and make the edit in the file. Both kinds of request happen from your command line, where Claude Code runs.